The report-pack skill in Anthropic's Small Business plugin covers what happens when a connector, a link to one of the owner's tools, fails during a run. Claude is told not to skip the run for that reason. The report pack still ships, and the gap is named so the owner can see what is missing. The skill's wording is "Ship it with the gap named."